**Q: I can see Claude using `bash_code_execution` on the server. Does its output come back as a normal `code_execution_result`?**

No, bash has its own block types. In a Claude Messages API response, look for a `bash_code_execution_tool_result` block. It has a `tool_use_id` and a `content` field that is either a `bash_code_execution_tool_result_error` or a `bash_code_execution_result`. The result block holds `stdout`, `stderr`, a numeric `return_code`, and a `content` array of `bash_code_execution_output` blocks, each with a `file_id`:

```json
{
  "type": "bash_code_execution_result",
  "stdout": "done\n",
  "stderr": "",
  "return_code": 0,
  "content": [{"type": "bash_code_execution_output", "file_id": "..."}]
}
```

The field names match those of `code_execution_result`, but the `type` strings differ, so match on the bash-prefixed names.